A grant seeker looking for California foundations that support youth education programs can put that request to Claude in one sentence. The reply lists foundations that match, along with Candid profile links, mission focus, and information on Candid transparency seals (Platinum, Gold, Silver, or Bronze). Claude produces the list by searching Candid's data with location and subject filters through the Candid connector, which is in beta and available on paid Claude plans.